A game writer drafts dialogue for shopkeeper characters and lives in the terminal. She wants to send a line to Claude from the shell without setting up a project.

The `ant` CLI sends a Claude Messages API request directly. The model, the token limit and the message are flags:

```bash
ant messages create \
  --model claude-opus-5-6 \
  --max-tokens 1024 \
  --message '{"role": "user", "content": "Hello, Claude"}'
```

Repeating `--message` sends several messages. For a longer exchange with Claude Opus 5.6, the request body (`model`, `max_tokens` and `messages`) can go in as YAML on standard input, for example with a heredoc:

```bash
ant messages create <<'YAML'
model: claude-opus-5-6
max_tokens: 1024
messages:
  - role: user
    content: Greet me as a grumpy blacksmith.
  - role: assistant
    content: What do you want?
  - role: user
    content: Now sell me a shield.
YAML
```

The YAML form avoids quoting each message on the command line.